Most everyday work in Claude Chat and Cowork goes well with no adjustment, because Claude arrives already set to a recommended trade-off between being thorough, answering quickly and conserving usage. That preset is the default effort level. Some tasks deserve more investment and others less, and for those a user can move the effort control up or down from the default.